**Adding a password to a PDF in Python**

Password-protecting a PDF starts by copying every page from a `PdfReader` into a `PdfWriter`. Two passwords are then set in one call, the user password followed by the owner password, and only afterward is the new file written. That call is `writer.encrypt("userpassword", "ownerpassword")` from the pypdf library, as shown in the research-agent demo's `pdf` skill in the claude-agent-sdk-demos repository from Anthropic.

```python
from pypdf import PdfReader, PdfWriter

reader = PdfReader("input.pdf")
writer = PdfWriter()
for page in reader.pages:
    writer.add_page(page)

writer.encrypt("userpassword", "ownerpassword")

with open("encrypted.pdf", "wb") as output:
    writer.write(output)
```